An astronomy club projects an agent's star-party planning onto a wall. The Ruby script dumps every raw event, and the audience only wants the agent's words plus a hint of what it is doing.

A Claude Managed Agents session streams many event types, and a `case` on `event.type` picks out the useful ones. Text lives in the `content` blocks of `agent.message` events, and tool-use events expose the tool's name as `event.name`. An `else` branch discards the rest. With the Anthropic Ruby SDK:

```ruby
stream = client.beta.sessions.events.stream_events(session.id)

stream.each do |event|
  case event.type
  in :"agent.message"
    event.content.each { |block| print block.text }
  in :"agent.tool_use" | :"agent.mcp_tool_use"
    puts "\n[Using tool: #{event.name}]"
  else
    # ignore other event types
  end
end
```

Event types are Symbols, hence the leading colons. This covers display only; a complete loop also answers paused tool calls and handles the idle, error and terminated events.